"Study Intervention Compliance" is Section 6.4 of the NIH-FDA clinical trial protocol template, an asset of the clinical-trial-protocol skill in Anthropic's anthropics/healthcare repository. It asks writers to define how adherence to the protocol will be assessed and, if applicable, verified, with plasma assays, electronic monitoring devices and daily diaries as examples. It further asks which documents are mandatory to complete, such as a participant drug log, and which source documents or records will be used to calculate compliance.